A mistake made while transcribing external study data can cascade through the rest of the research process, and such errors "almost always" happen, according to Benchling co-founder Ashu Singhal. Automating the transcription step with Claude significantly reduces them and helps stop that cascade, Anthropic's case study states. The Benchling feature that performs this automation is Data Entry Assistant.